Lucas runs an agent across kiosks, laptops and tall portrait displays, and forcing every capture into one fixed shape leaves some of them stretched. Anthropic's May 2026 computer use guide, covering the Claude 4.6 family and Opus 4.7, recommends an approach it calls "max API fit" for developers who want to maximize the visual information the model receives. Instead of a single size, the code computes for each image the largest resolution that fits the API limits while keeping the screen's native aspect ratio, using the full pixel budget available. Anthropic states the trade-off plainly: the method is slightly more complex, and the accuracy improvement over a fixed 1280x720 is modest. What Lucas gains is freedom from aspect ratio distortion, such as the kind that comes from forcing a 16:9 screen into a 4:3 display resolution.